A composite OEE above 100% or below 0% points to an error in one of its inputs. The composite is simply availability multiplied by performance multiplied by quality, so it has no independent source of its own. In the words of `reference/oee.md`, it "Follows from the components; a composite outside range means one is wrong". That file is the OEE reference of the daily-production-report skill in the Claude for Manufacturing plugin, found in the `anthropics/claude-plugins-official` repository.